A hobbyist who automates his greenhouse sensors with Claude Code wants to check on long tasks from the garden. His phone doesn't have the Claude app yet, and he is about to search for it by hand.

Claude Code has a shortcut. Inside a session, he runs:

```text
/mobile
```

The command shows a QR code for claude.ai/mobile. Scanning it opens the right app store for his phone, where he can install the Claude app, which is available for iOS and Android.

The app is what he needs for Remote Control, the Claude Code feature that connects a phone or browser to a session running on his own computer. After installing, he runs `/remote-control` in the session and finds it in the app's Code tab. Remote Control works on Pro, Max, Ultra, Team and Enterprise plans and does not support API keys.